A business intelligence developer has months of logs from a Slack data assistant and one afternoon to decide which charts to build from them.

Anthropic's data team feeds its Claude Tag telemetry, a structured event logged for every question the Slack analytics agent handles, into two views. The first is adoption: the fraction of agent queries that route through the governed layer instead of ad hoc SQL, broken down by surface and domain. The second is correctness: the rate of 👎 reactions and user corrections, broken down by domain.

The correctness view fills a timing gap. Anthropic measures performance with an evaluation suite, and the team's August 13, 2026 article calls the rate of 👎 reactions and corrections the online proxy for accuracy between eval runs. Building it requires recording, for each question, whether the user reacted or replied with a correction.